A translational scientist has a receptor sequence taken from a patient sample and thinks it would make an interesting design target for his colleagues' next session. The team's statement was adapted from the declared use case template in the Binder Gauntlet guide, part of Anthropic's anthropics/life-sciences repository, and it rules this out.

In the exclusions paragraph, the organisation says it will not submit patient-derived sequences, protected health information or customer-level clinical data. It also says it will not use the grant for work outside the declared categories, which in the template are "Drug and countermeasure discovery and preclinical support" and "Bioinformatics, computational biology, and research data infrastructure".

Because the program reviews an organisation's traffic against its declared use case, the team keeps the sequence out of the session and works from the declared inputs, such as public Protein Data Bank entries and UniProt records.